An online furniture store generates product descriptions with Claude. An editor checks each one against a list (dimensions mentioned, no unsupported claims, brand tone) and sends fixes back by hand. The developer wants to automate that loop while keeping a record of every round.

The matching technique on the Claude API is self-correction, the most common pattern of prompt chaining, which is splitting a task into sequential API calls. It has three steps:

1. Generate a draft description.
2. Have Claude review the draft against the editor's criteria.
3. Have Claude refine the draft based on that review.

Each step is a separate API call, so the application can log, evaluate, or branch at any point. The store can save every review, score the drafts, and send a badly failing description to the editor before the refine call runs.